## A network backstop for requests the driver misses

Some requests slip past a driver's interception, and anyone who connects to an open DevTools port controls the whole browser without authenticating, skipping both the policies and the `confirm` callback. Two network limits address this when a browser runs under `browser_toolset_20260801`, the beta browser toolset in the Anthropic TypeScript SDK. First, make the DevTools port reachable from the model loop's host and nowhere else. Second, limit the browser container's outbound traffic to the hosts that the task requires, using egress rules on that container.